The setup gate (Phase 3) of Anthropic's On-Call Kit tests whether playbooks mined from a team's incident history work. As defined in `eval/replay.md`, it requires at least 70% of replayed diagnoses to be graded ✅ (correct) or ⚠️ (partially correct), with zero 🚫 (harmful). A team that misses the bar applies the proposed playbook diffs after human review and re-runs with fresh holdouts, meaning resolved incidents the playbooks were not mined from. The bar is never lowered.